A week before a medical-device conference, program assistant Kofi has a pile of small record changes. One guest's registration needs correcting, a late attendee must be added, a keynote presenter has been replaced, and a new company has signed on to back the event.

Two tool groups in Blackthorn Forge MCP handle this list. The product is Blackthorn's MCP server, which gives Claude tools that work live against a Salesforce org running Blackthorn Events. The attendees and registrations tools let Claude create, update, look up and manage those records, which covers the correction and the late addition. The speakers and sponsors tools create and update records tied to events, which covers the new presenter and the new backer.

Kofi can refer to the conference by its name, since Blackthorn says the server resolves event names to Salesforce IDs.